**I'm signed in to the Claude Console and on the API keys page, but the button for making a new key is disabled. My teammate doesn't see it at all. What's going on?**

Creating a Developer API key, the secret that lets code call the Claude API, requires a role that allows it. When **Create key** is missing or disabled, there are two possible explanations: your role might not permit key creation, or an organization admin might have turned key creation off. To learn which roles can create keys and what to do next, check "Who can create which key" on the Developer API keys page of the Claude Platform docs.